**Q: Is there a way to see where a link in Claude Code goes before I click it? Also, my coworker gets a hand cursor over links and I don't.**

Hover over the link in fullscreen. Claude Code 2.1.353 (December 18, 2026) added tooltips that show a link's address on hover. The same release added the hand pointer over buttons and links in fullscreen, for the Ghostty, kitty and foot terminals. Neither feature is available on third-party providers. If your coworker sees the hand and you don't, compare four things: the terminal, whether fullscreen is on, the provider, and the version that `claude --version` reports.